The SearchAtlas Toolkit plugin, the official SearchAtlas command-line toolkit on the Claude marketplace, lists these commands: `/build-website`, `/business-report`, `/help`, `/launch-website`, `/my-account` and `/onboard-client`. They belong to a toolkit whose SEO, Google Business Profile (GBP), PPC, content and AI visibility workflows are powered by the SearchAtlas MCP (Model Context Protocol).